`{"type": "disabled"}`, given as the value of `workflows`, removes a `multiagent_20261001` agent's ability to start workflow runs in Claude Managed Agents (beta). It fits two situations: the user has said not to use workflows, or the user wants the agent's cost kept down. Because dynamic workflows default to on for this type, the value has to be sent explicitly. Later updates that omit `workflows` keep it off.

```
workflows: {"type": "disabled"}
```